The archive action on a workspace linked to a user profile stops that workspace's requests on Claude Platform, though the stop isn't always immediate. A platform deleting an Enterprise Frontier Safeguards (EFS) customer's profile doesn't leave the job to archiving. The deletion procedure starts earlier, with the platform halting every request that carries the customer's user profile ID. Archiving, which can't be undone, comes two steps later.